`patch_artifacts.py`, the script that writes patch products for the Claude Security plugin in Claude Code, limits its end-of-run cleanup in two ways. Each removal is fenced to the exact layout of the patch working ground: the `scratch-F<n>` workspaces, the `patch-<ts>` directory and `.claude-security-run/`. And when a path cannot be removed, the script prints a warning; it never treats that as a failed run.